Claude in Chrome, MCP and sandboxing are features related to computer use in Claude Code, each with a different job. Claude in Chrome provides browser automation for web-based tasks. MCP connects Claude to structured tools and APIs. Sandboxing is how Claude's Bash tool isolates filesystem and network access. Computer use itself, which in the CLI lets Claude control apps on macOS, runs on the actual desktop and is meant for things that nothing else can reach.